**An employee is leaving our HIPAA-enabled Claude Enterprise org. Their laptop has local Claude Code and Cowork sessions on it. Can I count on automatic cleanup to clear them?**

Don't count on it. Automatic cleanup of session data from Claude Code (local mode) and Cowork (local mode) runs only when a member opens the app, so it won't run on a laptop where the app stays closed.

Wipe the computer when the member leaves, and keep full-disk encryption on for members' computers. Under the unified HIPAA configuration, your organization is responsible for securing and deleting the session data that these local features store.